**`condition`: CEL matching on Okta claims**

`condition` holds a Common Expression Language (CEL) expression in the `match` block of an Anthropic federation rule. It is one of two ways to match custom Okta claims in Workload Identity Federation for the Claude API; the `claims` map is the other. The claims themselves originate in Okta, where they are added to the access token in the authorization server's **Claims** tab. Using either mechanism gives the rule finer-grained scoping.